The top-level `organization_id` in the Compliance API's effective organization settings response holds the organization's bare UUID, such as `91012d09-e48b-438e-a489-1bebfd8fa6f9`. It is the same value as `uuid` in the organizations list from `GET /v1/compliance/organizations`. It is not the `org_`-prefixed form that a field of the same name carries on Activity Feed, chat and project records.